Hour after hour, a chess-analysis agent in Java adds engine lookups and Claude's reasoning to one conversation. Its developer wrote a loop that deletes old entries from the message list before each request and would like the platform to handle the trimming.

Context editing on the Claude API covers this. It is a beta feature, configured in the Anthropic Java SDK through `.contextManagement(...)` with a `BetaContextManagementConfig`:

```java
.contextManagement(BetaContextManagementConfig.builder()...)
```

An edit strategy says what gets cleared, and the SDK offers two strategy classes: `BetaClearToolUses20250919Edit` for tool uses and `BetaClearThinking20251015Edit` for thinking. Stale engine lookups point to the first class, and accumulated thinking points to the second. The request goes through `client.beta().messages()` with the beta `MessageCreateParams`. Running `javap` on the edit classes shows their exact setter names.